**I run clinical studies and have never really used an AI tool. Is Claude Academy's "AI Fluency for Scientists" only for computational people?**

No, you are squarely in the intended audience. The beta course "AI Fluency for Scientists" on Claude Academy is written for working scientists in the life sciences, and that covers three kinds of work: bench, computational and clinical. Prior experience with AI isn't needed. It is a structured program about approaching your work in an AI-fluent way, and it begins with groundwork: planning how you will collaborate with an AI and deciding what data you feel comfortable sharing with it, before you hand over any of your work.